**My MCP change is tiny. Surely the conformance test rule only applies to major proposals?**

Size isn't the criterion. SEP-2484 (created 2026-03-27) weighed gating only "major" Model Context Protocol SEPs and rejected that option, because "major" is a subjective label.

The scope it chose is observable behavior, which is objective: either a conformant peer can detect the change, or it cannot. If your proposal is a Standards Track SEP and a conformant peer could detect what it changes, it needs a conformance scenario merged before it reaches `Final`, however small it is. A Standards Track SEP with no observable protocol behavior is exempt, as are Process and Informational SEPs. Where an in-scope question is settled by exemption, the sponsor confirms that the exemption is documented in the SEP.